Hundreds of students are using a chemistry homework helper when its developer wants to test a rewritten prompt. She hesitates, worried that the change will leak into their conversations or bump the agent to a new version, and considers cloning the agent first.

No clone is needed on Claude Managed Agents (beta). Creating her test session with `agent` set to an object of `type: "agent_with_overrides"`, the agent's `id`, and a new `system` value changes the prompt for that session alone. Overrides apply only to the session being created. The agent resource is not modified and no new agent version appears, so the other sessions that reference the same agent are unaffected.

The same scope means that nothing carries forward. A later session created with the plain agent ID runs on the agent's latest version, without her test prompt.